**Most Local Falcon report tools come as a list/get pair, so the competitor ones must include listLocalFalconCompetitorReports, right?**

Not according to the tool names on Local Falcon's Claude marketplace listing. The competitor report tools shown there both begin with "get":

```
getLocalFalconCompetitorReports
getLocalFalconCompetitorReport
```

They differ only by the final "s": `getLocalFalconCompetitorReports` is plural and `getLocalFalconCompetitorReport` is singular. The guess is understandable, because other report types in the Local Falcon plugin do pair a list tool with a get tool, as keyword reports do with `listLocalFalconKeywordReports` and `getLocalFalconKeywordReport`. Competitor intelligence is one of the areas that the listing names for the plugin's tools.